**Q: I heard Anthropic's teams use Claude Tag for debugging and support work too, not just writing tasks. True?**

That's right. In its August 28, 2026 article "How Anthropic employees use Claude Tag," Anthropic said its teams had been using the product over the previous several months in three such ways. They self-served data analysis in shared channels, worked through support tickets, and used it to help find the root cause of tricky bugs. Claude Tag is the product that brings Claude into chat tools like Slack, where a person tags @Claude in a thread and gets the results posted back in that thread.